An engineering director likes the idea of an automated assistant revising its own instructions, but she worries about changes appearing that nobody on her team has seen or agreed to.

Warp's self-improvement loop, described on claude.com on August 26, 2026, handles this through the format of the instructions. They live in skills, which are plain files, and agents are extremely good at updating plain files. When Warp's improver skill (a scheduled observer agent) proposes an edit to the inner skill, which holds the domain instructions, the edit is reviewable, approvable and mergeable like any other file change. It can flow through a normal PR and code-review workflow, where a human reviews, approves and merges it. Once the edit is merged, the next run of the inner skill inherits the improvement.